**Q: I closed the Claude Science window on Windows, but the uninstaller won't run. What am I missing?**

Closing the window leaves the Claude Science desktop app running, and the uninstaller doesn't run while the app is running. Right-click the Claude Science icon in the notification area of the taskbar and choose **Quit Claude Science**.

After that, you have two ways to uninstall. Open Windows **Settings**, go to **Apps > Installed apps**, and uninstall **Claude Science**, or run this in a terminal:

```
claude-science uninstall
```

Both methods keep your data. The desktop app has closed and is no longer offered for download, so it can't be installed again once removed.